**Can a prompt edit pay for itself?**

Text added to a prompt to save money has a cost of its own, because it consumes input tokens on the requests that carry it. In a cost-focused eval hill-climb on a Claude API app, where each round tests one change against a fixed eval, multiply the text's input tokens per request by the number of requests per case and weigh the result against the predicted saving. A candidate that fails can be dropped before using a round. This step is known as pricing the instruction first.